Halfway through building a pet-grooming appointment assistant, a developer relabelled his tool server from `my-tools` to `grooming` in one part of the agent definition and left the old label in another. He now wonders which strings have to agree.

An agent in Claude Managed Agents receives an MCP server's tools through an `mcp_toolset` entry in its `tools` array. That entry points at the server by name: `mcp_server_name` matches the `name` of the declaration in `mcp_servers`. Restoring one label in both places fixes his TypeScript definition:

```typescript
const agent = await client.beta.agents.create({
  name: "MCP Agent",
  model: "claude-opus-5-6",
  mcp_servers: [
    { type: "url", name: "my-tools", url: "https://my-mcp-server.example.com/sse" },
  ],
  tools: [{ type: "mcp_toolset", mcp_server_name: "my-tools" }],
});
```

The call lives in the SDK's beta namespace. The URL appears only in `mcp_servers`, and any credentials for that server go in a vault attached to the session.